**What will our scripts see if someone switches the Compliance API off?**

*We have several nightly jobs, and I'd like to know the failure signature before an administrator ever flips that setting.*

Expect the same response you would have received before the Claude Compliance API was first enabled: a 400 `invalid_request_error` with the message "Compliance API is not enabled for this organization". It comes back from every endpoint once an administrator turns the API off, so all of your jobs would fail alike until it is enabled again and the requests are resent.

One arrangement is an exception. For a linked Claude Console organization with Enterprise Frontier Safeguards, certain endpoints keep working while its parent organization's Compliance API is off.